# Design note: the first start in Claude Desktop on 3P

Claude Desktop on third-party platforms (3P) greets a new user in up to two steps, a question and a guided setup, and gives admins one key that skips both.

**The question.** From version 20.3155.0, the app asks a new user what kind of work they do before it shows the home screen. A user is new when the app's data folder for their account on the device holds nothing from earlier use, so updating the app doesn't bring up the question. The app also doesn't ask on a Windows virtual desktop that it recognizes as one that resets when users sign out. Product analytics, while they are on, can include the answer.

**The guided setup.** After the question, Claude can start a guided setup as the user's first task, which is a conversation in the Claude tab with more tools than a chat. The condition is that the user has a connector, a plugin, or a plugin marketplace from the organization's configuration. In the task, Claude shows the plugins and connectors that the organization set up. Like any other task, it sends requests to the organization's inference provider.

**The opt-out.** In Claude Desktop 20.10192.0 or later, this setting skips the question and the guided setup:

```json
{
  "disableFeatureDiscovery": true
}
```

The key has a further effect: it hides the app's announcements of new features. It doesn't take the guided setup away, since a user can still start it by entering `/setup-claude` in the message box.